A marketing coordinator has a folder of brand notes and a small script, and she wants to package them so that Claude can apply them on its own. She isn't sure which files are mandatory.

The package is a Claude skill. Every skill is a directory that contains at minimum a skill.md file, the core of the skill. That file must start with YAML frontmatter, a block of metadata holding two required fields, `name` and `description`:

```yaml
name: Brand Guidelines
description: Apply Acme Corp brand guidelines to all presentations and documents
```

Beyond those fields, a skill can also contain additional metadata, instructions for Claude, reference files, executable scripts, or tools, which is where her notes and script belong. Skills are available on the Free, Pro, Max, Ultra, Team, and Enterprise plans and require code execution to be enabled.